**Q: I'm new to attribution reports. What do "sourced" and "influenced" mean when Claude labels deals with the Common Room plugin?**

These labels come from path A, the action-first domain match in the plugin's roi-attribution skill. An opportunity is **sourced** when a successful action of a type agreed to count as sourcing happened on the company's domain before the opportunity was created and within the lookback period. It is **influenced** when any action came before close. Otherwise it is not attributed.

This attribution is account-level: the opportunity is at a company the rep acted on, but it did not necessarily come from those contacts. If a contact the rep acted on (`recordId`) is on the opportunity, the match becomes contact-level, the strongest evidence path A gives.